To keep audit trails apart, a construction firm's developer is about to make three separate vaults: one each for a scheduling agent, a purchasing agent, and a safety-report agent. All three run on Claude Managed Agents and call the same project-management MCP server.

With workload authorization grants (beta, available by request), separate vaults aren't needed to get separate identities. A `wag` credential in a vault names the server to call. It says nothing about which agent is calling. When the three agents share one vault, they still act as three distinct callers. The grant that Anthropic signs for each one, a short-lived JWT, carries that agent's own agent ID, and each agent receives its own access token.

The developer can therefore create one vault, add one `wag` credential for the server, and reference that vault from sessions of all three agents.